Needing more Claude API usage than a tier's published figures allow is handled by requesting higher limits. Those figures work only as ceilings: they say how much usage is allowed at most and guarantee no minimum. Anthropic intends them to cut down on accidental overspending and to spread resources fairly across users. They are known as the standard limits for each usage tier.